`thinking.block_binding.prefix_mismatch_behavior` set to `"drop_block"` is the fallback for multi-turn code that uses Claude's MCP connector (beta) on platforms lacking `mcp-client-2026-09-15`, the beta that pins a remote MCP server's tool list. When the server's tools change, the setting drops the affected thinking blocks. It belongs to beta `thinking-binding-controls-2026-08-01` and can be used where the platform offers that beta. The pinning beta is on the Claude API and Claude Models on Google Cloud (Anthropic managed), so the fallback is meant for other platforms.

```
thinking.block_binding.prefix_mismatch_behavior: "drop_block"
```